A marketplace for text-editor plugins needs compatibility reports: one agent gathers facts about a plugin, another plans the work and writes the verdict. The developer isn't sure what to create first, or whether both must share a model.

With multiagent orchestration in Claude Managed Agents (beta), the order is subagent, lead, session, because each step references the previous ID. The models can differ. In Python:

```python
research_agent = client.beta.agents.create(
    name="researcher",
    model="claude-haiku-5-5",
    mcp_servers=[
        {"type": "url", "name": "github", "url": "https://api.githubcopilot.com/mcp/"},
    ],
    tools=[{"type": "mcp_toolset", "mcp_server_name": "github"}],
)

lead_agent = client.beta.agents.create(
    name="lead",
    model="claude-opus-5-6",
    tools=[{"type": "agent_toolset_20260401"}],
    multiagent={
        "type": "multiagent_20261001",
        "subagents": {
            "type": "enabled",
            "predefined_agents": [{"type": "agent", "id": research_agent.id}],
        },
    },
)

session = client.beta.sessions.create(
    agent=lead_agent.id,
    environment_id=environment.id,
    vault_ids=[vault.id],
)
```

The vault carries the researcher's GitHub credential. On Amazon Bedrock, the `multiagent` block takes only the `coordinator` type, so this configuration isn't available there.